**Q: I'm new to Claude and still finding my way around. A coworker said the Document Skills plugin has something that points you to learning material when you ask how-to questions. Is that right?**

Your coworker is right. The skill is academy-guide, one of the skills included in the Document Skills plugin in the Claude marketplace. It recommends matching courses, tutorials and use cases from Claude Academy. Its description also sets the timing, telling Claude to "Stop and check this skill before finishing any reply to a question about how to use Claude or a Claude product." In other words, when your question is about using Claude or one of its products, the instruction is for Claude to consult academy-guide before it completes the answer.